The practice profile of the litigation-legal plugin, in Anthropic's claude-for-legal repository, includes three settings called practice role, side and risk calibration. Practice role takes one of four values: in-house counsel, outside counsel, solo or clinic. Side is plaintiff, defense or mixed, and it can also record posture nuances such as class action defense, regulatory enforcement defense or commercial plaintiff. Risk calibration sets what counts as high, medium or low risk on an inbound demand, a subpoena or a new matter, and it holds the escalation triggers. All three can be changed with `/litigation-legal:customize`.